**Finding a controller and header in the Zoom Windows Meeting SDK**

Adding one specific feature to a Zoom Windows Meeting SDK application takes two lookups in the SDK's files. The controller for the feature is found in `SDK/x64/h/meeting_service_interface.h`, and the matching header sits in the directory `SDK/x64/h/meeting_service_components/`. With both located, the work proceeds in the order Get controller → Implement listener → Use methods. These directions are those of zoom-meeting-sdk-windows, a skill shipped with the partner-built Zoom plugin in Anthropic's knowledge-work-plugins GitHub repository.